Knowing where to focus before a disruption is the stated goal of a network risk-scoring capability offered through the Claude Marketplace. Five areas are covered: single-source dependencies; demand, facility and supplier concentration; geographic exposure; capacity; and transport-time risk. This description comes from the listing for Optilogic, the supply chain platform that Claude can be connected to.